Work in a Managed Agents application on Claude Platform is split between two parts. Running the agent loop falls to the session. Executing the developer's own tools, when the session makes custom tool calls, can be handed to an SDK helper. A developer writing in Go, Python or TypeScript finds that helper in the SDK as the session tool runner. It is part of the tool runner's beta support for Managed Agents, which covers all models on the Claude API and Claude Platform on AWS.